**Q: Did MCP invent the ID-JAG token? And if two vendors both say they support it, are they implementing the same thing?**

ID-JAG (Identity Assertion JWT Authorization Grant) comes from the IETF OAuth working group, which defines it in `draft-ietf-oauth-identity-assertion-authz-grant`. MCP's Enterprise-Managed Authorization extension uses it as the token that the enterprise identity provider issues and the MCP server's authorization server accepts.

Two vendors may not be on the same revision, because implementations track different revisions of the draft. Janssen Project, for example, targets draft revision 04, while Keycloak's guide targets revision 01. Check each vendor's documentation for the revision it targets.